Kofi builds internal tools for a furniture maker and has created a Zoom app for a bot that answers warehouse questions. He copied the Client ID and Client Secret and wonders whether anything else must go into his configuration.

Three more values are required. The `build-zoom-team-chat-app` skill in the Zoom plugin for Claude lists these credentials as used by the Zoom Chatbot API, each with its place inside the app in the Zoom Marketplace:

| Credential | Location |
|---|---|
| Account ID | App Credentials → Development |
| Bot JID | Features → Chatbot → Bot Credentials |
| Secret Token | Features → Team Chat Subscriptions |

The Account ID sits on the same screen as the Client ID and Client Secret, while the other two are under Features. In the skill's sample request to `POST https://api.zoom.us/v2/im/chat/messages`, the Bot JID is passed as `robot_jid: process.env.ZOOM_BOT_JID`.